Working across accounting data from one conversation with Claude is the purpose of a Claude marketplace listing that links Claude to Entendre's Unified API. That listing, found on Anthropic's site at claude.com/marketplace/plugins/entendre, belongs to Entendre, and its one-line summary reads "Manage accounting and reporting with agents".